The total from `messages/count_tokens`, the Claude API endpoint that counts input tokens before a message is sent, might include more than the developer's own content. Anthropic can add tokens automatically for system optimizations, and those might appear in the count. They carry no charge: system-added tokens are not billed, and billing reflects only what the developer provided.